**Q: How does the inventory-planner skill know how I write to my suppliers? I've never given it a sample, and I'd hate for an email to sound like someone else.**

Anthropic's small-business plugin has a shared voice profile, and the inventory-planner skill drafts vendor emails in the owner's voice from it. When no profile exists yet, the skill has Claude follow that file's "When there is no sample" instruction and ask for three emails you have already sent a supplier. You can decline. In that case Claude is told to write the email plain and neutral and to say that it is not in your voice. The skill's rule is never to invent a personality for someone's vendor relationship.